**Which `stop_reason` values should my streaming code handle, and what do I do with each?**

After a streamed Messages API reply, `stop_reason` says why Claude stopped, and in the Anthropic Python SDK you read it from `stream.get_final_message()` when the loop is over. Four values deserve a branch in your code:

- `end_turn`: Claude completed the reply.
- `max_tokens`: the reply ran into the length limit set in your request, so it is incomplete.
- `refusal`: Claude declined to respond. Throw away the text and clear whatever you already showed on screen.
- `None`: the stream ended early. Handle it as an interruption.

Check the value even when no exception was raised, because a stream can end without an error and still be unfinished.